DataGrail, a privacy operations plugin listed in the Claude marketplace, provides five tools whose names concern cookies, tags, banners and consent:

- `fetch_cookies`
- `fetch_tags`
- `get_banner_status`
- `get_consent_privacy_policies`
- `get_consent_updates`

Two of them use the `fetch_` prefix and three use `get_`. They sit within a list of 24 tools that also covers integrations, privacy requests and tickets, assessments, inventory and risks.